The `computer_toolset_20260801` toolset was mandatory for computer use with Claude Opus 5.5 (`claude-opus-5-5`) on the Claude API and on Claude Models on Google Cloud (Google managed) from the model's launch on September 22, 2026. On those two platforms, the earlier tool, `computer_20251124`, returned a 400 error. Amazon Bedrock was the exception, because `computer_20251124` kept working there with Claude Opus 5.5.